**Briefing: the developability checks in Binder Gauntlet**

Binder Gauntlet is a skill in Anthropic's anthropics/life-sciences GitHub repository (the `binder-gauntlet` folder) for designing and checking de novo miniprotein binders. Its developability checks reference describes what Claude should compute for each design, using open tools only.

*Inputs and cost.* Each check starts from the binder's sequence and the designed (or re-predicted) model of the binder–target complex. The software is python, biopython, freesasa (or biotite/prody) and DSSP. Everything runs on CPU and takes seconds per design.

*What one script covers.* The file `scripts/sequence_profile.py` produces a single table of the items that need only the sequence: motif counts and positions, pI (isoelectric point) and net charge, hydrophobic and charged windows, candidate protease sites, A280 and cysteines. Exposure, interface membership and anything else that depends on structure are calculated separately from that table.

*Stability and designability.* These are judged through proxies. Claude re-predicts the monomer and reports pLDDT and RMSD to the design. It scores the designed sequence on the designed backbone with ProteinMPNN or SolubleMPNN to get an inverse-folding log-likelihood, adding an ESM-family language-model pseudo-log-likelihood if one is available. It also redesigns the backbone N times and reports the median sequence identity to the design and how many redesigns refold to the backbone. High recovery together with many refolding alternatives indicates a designable, robust backbone. Sanity checks confirm that helix capping residues are present, that the core has no buried unsatisfied polar side chains, and that there are no large internal cavities.

*How results are reported.* Claude is told to report the values and set them beside reference proteins or controls. It is told not to invent pass/fail cut-offs.